**Q: We piloted Claude Desktop on one laptop and it connects to Claude for Government fine. How do we get it onto all the agency's machines without visiting each one?**

Use your device management system, such as Intune, Configuration Manager, or Jamf, and push two things through it: the Claude Desktop installer and a configuration profile. The profile carries the settings that point the app at Claude for Government, because a fresh install connects to claude.ai otherwise. The management system installs the app with elevated rights, so end users need no administrator rights to install it. Deploy the profile before the app wherever you can. A user whose device already has the profile lands directly on the Claude for Government sign-in screen at first launch.